**Q: With the `Agent` class from claude-quickstarts, I assume I have to pick either local Python tools or MCP server tools. Do I need two separate agents to use both?**

One agent is enough. The `Agent` class in the `agents` project of anthropics/claude-quickstarts can combine local tools and MCP server tools, and the README's example does exactly that. Local tools go in the `tools` list, and MCP servers go in the `mcp_servers` list. The example's local tool is `ThinkTool`, imported from `agents.tools.think`.

```python
from agents.agent import Agent
from agents.tools.think import ThinkTool

agent = Agent(
    name="MyAgent",
    system="You are a helpful assistant.",
    tools=[ThinkTool()],  # Local tools
    mcp_servers=[
        {
            "type": "stdio",
            "command": "python",
            "args": ["-m", "mcp_server"],
        },
    ]
)
```

The tool is passed as an instance, `ThinkTool()`.